**Keeping a schema-mismatched response out of a thread**

Recovery from a structured outputs mismatch requires leaving the bad response out of the conversation. On a Claude API message thread, that response may remain stored in the thread, so the remedy is a fresh thread that omits it. A thread's stream may also finish with an `error` event when a strict tool call was partly delivered. Both behaviors are the message thread variant of `schema_enforcement_failed`, seen on models later than Claude 5.5.